Clicking **Save** on a permission change gets an airline caterer's developer nowhere. He is trying to let Anthropic use the Google Cloud key meant for a Claude meal-planning tool, he holds admin rights on the key, and the grant is still blocked.

One cause to check is domain restricted sharing, the Google Cloud constraint `constraints/iam.allowedPolicyMemberDomains`. When a Google Cloud organization enforces it, the constraint blocks the grant to the Anthropic service account that customer-managed encryption keys (CMEK) with Google Cloud KMS depend on, `anthropic-cmek-client-us@gcp-anthropic-cmek-clients.iam.gserviceaccount.com`.

There are two ways through. The organization can add a project-level exception for the project that holds the key, or it can allow Anthropic's Cloud Identity customer ID. For the second route, the developer contacts Anthropic to get the ID. With either change in place, he can make the grant again.